**Append only, or strip from the edit forward**

Never changing a past turn is one safe policy for replayed reasoning; deleting every `thinking` block from the changed turn to the end of the conversation is the other. Those two are all a harness has when the API cannot be asked to drop mismatched blocks on its behalf. This situation arises on Claude Sonnet 5.5 in one thinking mode, where sending `block_binding` returns a 400 and `drop_block` therefore does not exist. That mode, the model's substitute for `"disabled"`, is `"between_tools"`.